**Annotated example: a `response_requested` Safety Notice**

Four days after Anthropic sent a Safety Case (a request to investigate messages under the Enterprise Frontier Safeguards beta), a triage analyst finds this file at `review-notices/rvn_01Jt5Yw2MnQx8VbK4zRcHd6F.json`:

```json
{
  "schema_version": 1,
  "id": "rvn_01Jt5Yw2MnQx8VbK4zRcHd6F",
  "case_ids": ["rvc_01Hq3Zt8KpWv5NcR2yLbXs7D"],
  "kind": { "type": "response_requested" },
  "created_at": "2026-11-27T18:00:00Z",
  "message": "Anthropic has found no valid response to the Case in case_ids. Review the Case and write your response file before the time in respond_by. If you wrote a valid response file in the last hour, ignore this notice.",
  "respond_by": "2026-11-30T18:42:07Z"
}
```

This is a Safety Notice, a message from Anthropic. Its `id` begins with `rvn_` and names the file, which Anthropic will never modify.

The analyst reads `case_ids` first. It lists one Safety Case here, and it can list several. An empty list would mean that the notice is about the whole organization.

Next comes `kind.type`, which is one of `response_requested`, `warning`, or `question`. The value here calls for writing the Safety Case's response file. A `question` is answered differently, by contacting the Anthropic account team.

The `message` holds up to 2,000 characters and never quotes a Transcript, the copy of a prompt and Claude's response. A reviewer who needs the flagged content opens the Transcript itself.

Last is `respond_by`, the time by which Anthropic asks for an answer, which can be `null`. The Safety Case was created at `2026-11-23T18:42:07Z`, so this value falls at the end of its 7 calendar days. A later `respond_by` would not have lengthened that window.

Since some Safety Notices never appear as files, the analyst also checks the Safety Cases API, which lists all of them.